Tomás, the IT administrator at a publishing house, keeps an Admin API key in his scripts folder. He plans to use it to edit the settings that let the company's build system obtain Anthropic tokens without a stored secret of its own.

That key won't work here. Those settings live in a workload identity federation rule, and the Claude API's Update Federation Rule endpoint, `POST /v1/organizations/federation_rules/{federation_rule_id}`, does not accept Admin API keys. It requires an OAuth access token with the `org:admin` scope. There are two ways to get one: from a workload identity federation rule, or by logging in with this command:

```bash
ant auth login --scope org:admin
```

Tomás sends the token in the `Authorization: Bearer` header. An OAuth token can manage rules whose `oauth_scope` is `workspace:developer` or `workspace:inference`; rules with other scopes may need a Console session.